**Validate External Key can report failure with HTTP 200**

Validate External Key, the Claude API endpoint that runs an encrypt/decrypt roundtrip against the customer's KMS (key management service) key, can deliver a failed result inside an HTTP 200 response. The outcome of the check is therefore read from the `status` field of the body, not from the HTTP status code. This example body arrives with a 200:

```json
{
  "error": "error",
  "status": "failure",
  "type": "external_key_validation"
}
```